**Q: We're planning a device study, and another team here has a drug trial. Would the clinical-trial-protocol skill write the same contraindications for both? And what about heart conditions?**

Partly the same. In Anthropic's clinical-trial-protocol skill (anthropics/healthcare), the intervention-contraindication exclusions include hypersensitivity or allergy, a prior severe reaction, and conditions precluding safe administration. One item differs by intervention type. Devices get anatomical contraindications, while drugs get class-specific ones, such as autoimmune disease for an immunotherapy.

Heart conditions are a separate cardiovascular category of exclusion criteria. It lists uncontrolled hypertension, for which the protocol must define the threshold; recent MI (myocardial infarction), unstable angina or CABG (coronary artery bypass grafting); and significant arrhythmia or QTc prolongation. The skill asks Claude for 3-5 contraindication criteria and 2-3 cardiovascular ones.